Billing line items that show "Claude Enterprise" as the seat name, and seat type labels that no longer say Standard or Premium, are expected results of Anthropic converting an organization to usage-based seats. SCIM group mapping labels are the third item touched, and they may have to be updated. All of these changes arrive on the day of the Claude Enterprise seat migration.